To learn what a Claude API parameter or response field means while coding in TypeScript, hover over it: most modern editors show the docstring that the Anthropic TypeScript SDK supplies. Methods are documented the same way. Every request parameter and response field also has a TypeScript definition, so a request object can be typed before it is sent:

```typescript
const params: Anthropic.MessageCreateParams = {
  model: "claude-opus-5-6",
  max_tokens: 1024,
  messages: [{ role: "user", content: "Say hello there!" }]
};
```

Passing `params` to `client.messages.create(params)` yields a result whose type is named `Anthropic.Message`.